With `--max-concurrent-calls` at its default of `1`, the `ant` CLI worker for self-hosted Claude Managed Agents (beta) executes a session's tool calls one at a time. A higher number lets calls run concurrently under the same rules as in the SDK, and `-1` lifts the limit entirely. `ant beta:worker poll` ignores the flag when it has an `--on-work` script; in that setup, pass it to the `ant beta:worker run` command that your script starts.

```bash
ant beta:worker run --max-concurrent-calls 4
```